# Code review: adding a Mantle model to the Claude Code picker

A teammate connects to Amazon Bedrock without a gateway and has set both `CLAUDE_CODE_USE_BEDROCK=1` and `CLAUDE_CODE_USE_MANTLE=1`. Mantle is the Amazon Bedrock endpoint with the native Anthropic API shape, and enabling both variables lets one session call it and the Invoke API, which helps because Mantle may not offer every model in use. The proposed change to the Claude Code settings file:

```json
{
  "availableModels": ["opus", "sonnet", "haiku", "anthropic.claude-haiku-4-5"]
}
```

**The approach is right.** Listing a Mantle ID in `availableModels` is how it appears in the `/model` picker. Entries that start with `anthropic.` become custom picker options, and those matching the Mantle format are routed to Mantle. Other model IDs in this session go to the Invoke API.

**The ID is well formed.** Mantle IDs use the `anthropic.` prefix with no version suffix, as `anthropic.claude-haiku-4-5` and `anthropic.claude-sonnet-5` do. Please confirm that the organization has been granted this model, since availability depends on that, and substitute a granted ID if it has not.

**Change requested: `haiku` will disappear.** The bare `haiku` alias and `anthropic.claude-haiku-4-5` resolve to the same model family, and the merge keeps only the more specific entry. To keep that version selectable, list a version prefix or full ID:

```json
{
  "availableModels": ["opus", "sonnet", "claude-haiku-4-5", "anthropic.claude-haiku-4-5"]
}
```

**One side effect to remember.** `availableModels` also limits the picker to the entries that it contains, so check that the list names every model that the team wants to select.